**Q: I'm new to the browser tools in Claude's beta Messages API. Is there an action that only moves the pointer somewhere and doesn't click anything?**

There is, and it's called `mouse_move`. It moves the pointer to a viewport coordinate without clicking. Its input type is `BetaBrowserMouseMoveInput`, and a call to it appears as a `tool_use` block with `name: "mouse_move"` and `toolset_name: "browser"`. A viewport coordinate is a point measured in viewport pixels, the same frame as a full-viewport screenshot. The browser toolset also has a related action, `hover`, which moves the cursor without clicking to either a coordinate or an element, whereas `mouse_move` is described for a viewport coordinate.